**From HTTP status to Java exception for the Claude API**

When the Claude API answers a Java application with an error status, the status decides which exception to catch. The Anthropic Java SDK maps them as follows:

| Status | Exception |
| --- | --- |
| 400 | `BadRequestException` |
| 401 | `UnauthorizedException` |
| 403 | `PermissionDeniedException` |
| 404 | `NotFoundException` |
| 409 | `ConflictException` |
| 413 | `ContentTooLargeException` |
| 422 | `UnprocessableEntityException` |
| 429 | `RateLimitException` |
| 504 | `GatewayTimeoutException` |
| 529 | `OverloadedException` |
| Any 5xx, including 500, 504 and 529 | `InternalServerException` |

Import all of these classes from the package `com.anthropic.errors`.